**JSON config (redacted)**

**JSON config (redacted)** is an **Export** menu option in Claude Desktop's in-app configuration window for third-party inference. It generates a file to import into the Enterprise Admin Console. The menu offers it when the window is in read-only mode, which happens when a managed profile on the device sets any key other than app-behavior keys. The option requires Claude Desktop 4.23118.0 or later.